**Finding the output after the operations and statistics step**

Someone who wants the whole protocol in one document after the operations and statistics stage should open `waypoints/02_protocol_draft.md`, because every protocol section is concatenated there. A reader interested only in Sections 8-11 can open `waypoints/04_protocol_operations.md`, a file newly created for those four sections. Both writes are made by Step 4 of the clinical-trial-protocol skill, which Anthropic publishes in its life-sciences repository on GitHub.